**Q: There's supposedly a toggle that gives me a federation rule for MCP tunnels, but I'm not creating the tunnel in the Claude Console at all. Am I stuck?**

No. The Workload Identity Federation rule that authenticates the MCP tunnel setup component can come from either of two places, depending on who creates the tunnel.

If you create the tunnel yourself in the Claude Console, turn on **Set up programmatic access** during creation. If the setup component will create the tunnel for you, as in your case, create the rule directly on the Workload identity page of the Claude Console, at `platform.claude.com/keys/workload-identity`.

Either way, record the rule ID (`fdrl_...`) and your organization ID for the Docker Compose deployment. MCP tunnels on Claude Platform are in research preview and require requesting access.